**Q: I'm tracking token use on dreams in the Claude API. My impression is that the numbers I read right after canceling a dream might not be the last ones. Do I have that right?**

You do. In the beta Dreams API, `BetaDreamUsage` reports the tokens that a dream has used so far, and those counts can keep changing after a cancel.

Earlier in the lifecycle, the counts are zero while the dream is `pending`, and they update while it is `running`. A dream is an asynchronous job that uses past sessions to produce a reorganized version of a memory store. To read its token usage at any point, get the dream with `GET /v1/dreams/{dream_id}`.